**Claude Code: Review Session Changes** is a Command Palette command of the Claude Code VS Code extension. Running it opens a read-only diff tab showing the files that Claude edited in the current session. The tab is not guaranteed to be complete: it can omit some files, such as those changed only by shell commands. The Command Palette opens with `Cmd+Shift+P` on Mac or `Ctrl+Shift+P` on Windows and Linux.